**Setting the inline result limit on an older Python Agent SDK**

A project pinned to a Python Agent SDK release between 0.1.55 and 0.2.139 can still control how much of a tool's text result Claude Code keeps inline in the conversation. On those versions, the value is supplied as the keyword argument `maxResultSizeChars` when constructing `ToolAnnotations`. What they lack is the typed field of that name, which needs version 0.2.140 or newer.

```python
from claude_agent_sdk import ToolAnnotations

annotations = ToolAnnotations(readOnlyHint=True, maxResultSizeChars=300000)
```